Claude Cookbook is the name of Anthropic's collection of code samples and implementations, all meant to be replicable. Its address is https://platform.claude.com/cookbook. It belongs to the Claude Platform learning resources, alongside Quickstarts, Courses, the use case guides and the glossary. What sets the Cookbook apart within that group is its content: sample code and implementations that a developer can reproduce.